**Q: In a Claude Code cloud session, Playwright finds a browser fine, but I use a different tool that looks for Chrome. Is there a browser it can pick up?**

Yes. Cloud sessions have a built-in Chromium, and Claude Code 2.1.318 (November 4, 2026) added the usual Chrome names to cloud sessions so that tools other than Playwright can find it.

Two names lead to the browser: `google-chrome` and `CHROME_PATH`. A tool that looks for Chrome through either of them finds the built-in Chromium. Keep in mind that the browser behind those names is Chromium, even though the names say Chrome. This addition was specific to cloud sessions.